When an MCP server wants field values from the user during a Claude Code task, it describes them in a schema such as this one:

```json
{"type": "object", "properties": {"username": {"type": "string", "title": "Username"}}}
```

An `Elicitation` hook, the hook that intercepts such requests, finds that object under `requested_schema` in its input. The accompanying `"mode": "form"` identifies the request as form-mode elicitation, which is the case these hooks meet most often.